**Q: I'm new to this. Claude's reply has an explanation and a SQL query in it, and I don't want to send all that to my database. How do I grab just the query in Python?**

Split the response on its XML tags. In the Claude Cookbook guide "Text to SQL with Claude" (September 23, 2024), the prompt asks Claude to put its reasoning in `<thought_process>` tags and its query in `<sql>` tags, so each piece can be cut out:

```python
result = generate_sql(prompt)
thought_process = result.split("<thought_process>")[1].split("</thought_process>")[0].strip()
sql = result.split("<sql>")[1].split("</sql>")[0].strip()
query_result = run_sql(sql)
```

Here `generate_sql` and `run_sql` are the guide's own helper functions: the first gets Claude's response, and the second executes SQL. Only the extracted `sql` string is executed. The guide just prints the reasoning.